`BetaTelemetryDestinationWorkspace`, the beta Claude API object for a workspace on a telemetry destination's workspace list, does not have an `id` field. Its identity comes from a pair of fields: `telemetry_destination_id` and `workspace_id`. Taken together, the destination's ID and the workspace's ID pick out the entry. The Add a Telemetry Destination Workspace endpoint returns this object.